**Q: Our cloud VM already has an instance role. If a user skips the AWS login on it, Claude Code will just pick up that role for SSH sessions, right?**

It won't. This concerns SSH remote sessions in Claude Desktop on third-party (3P) 20.12914.0 or later, where the configured credential kind relies on an AWS or Google sign-in kept on a Linux or macOS host. If the host has no AWS profile or Google credentials file that fits, Claude Code doesn't fall back to the host's own instance role or service account.

Each user therefore has to prepare each host once, in a terminal there, with the profile, sign-in, or credentials file that the configured kind calls for.